**Q: I'm looking through the Zoom plugin for Claude and found a skill about the Probe SDK. What is that SDK for?**

It is a readiness check that runs before real-time media starts. The probe-sdk skill in the Zoom plugin, a partner-built Claude plugin in the anthropics/knowledge-work-plugins GitHub repository, says that the Zoom Probe SDK answers a single question: "Can this user/device/network support an acceptable experience?" The question covers three things at once, namely the user, the device and the network. The SDK runs diagnostics and produces live stats and a final report, and the app's interface uses those results to decide whether to allow the user to join, show a warning, or block the join.